**Q: Contents of a single semester folder under `handoffs/` in the legal-clinic plugin?**

Two kinds of file. In the legal-clinic plugin of Anthropic's claude-for-legal repository, each semester folder contains one `_summary.md` and one `[case-id].md` handoff memo for every active case. The `_summary.md` file is a cross-case rollup: it records what is transitioning and from whom to whom. The layout looks like this:

```
handoffs/
├── _README.md
└── [YYYY-semester]/
    ├── _summary.md
    ├── [case-id].md
    └── ...
```

The `_README.md` file sits at the top of `handoffs/`, outside the semester folders, while the summary and the case memos sit inside them.